A correction to a memory in a Claude Managed Agents memory store (public beta) can be made to apply only if the text still matches what was last read. The developer keeps the hash from the read and sends it along with the new content. In the Python SDK that hash travels in the `precondition` argument of `memories.update`:

```python
mem = client.beta.memory_stores.memories.retrieve(memory_id, memory_store_id=store.id)
client.beta.memory_stores.memories.update(
    mem.id,
    memory_store_id=store.id,
    content="CORRECTED: Always use 2-space indentation.",
    precondition={"type": "content_sha256", "content_sha256": mem.content_sha256},
)
```